A museum's education lead is planning a school-visit slideshow and likes to see her design options before choosing. She asks a colleague whether the presentation connector they use with Claude has any way to enumerate what is on offer, such as looks, layouts and small graphics.

Her colleague points to the tool list of Beautiful.ai MCP, the Beautiful.ai connector in the Claude marketplace. Five of its tools are listing tools, recognizable by the prefix `list_`:

- `list_icons`
- `list_shared_knowledge_notes`
- `list_shared_themes`
- `list_slide_templates`
- `list_themes`

Themes appear twice, once as `list_themes` and once as `list_shared_themes`. Icons and slide templates each have one tool. The remaining tool is named for shared knowledge notes; according to the marketplace listing, the connector's shared knowledge base is written only by Beautiful.ai staff admins.